A developer at a bike-rental company wants an AI model to check bookings and update reservations through the company's existing web API. She writes Python, her colleague prefers TypeScript, and both would like Claude to follow a proper guide while helping.

Anthropic's anthropics/skills GitHub repository contains one: the mcp-builder skill, at `skills/mcp-builder/SKILL.md`. Skills are folders of instructions, scripts and resources that Claude loads dynamically to improve performance on specialized tasks. This one is a guide for creating high-quality MCP (Model Context Protocol) servers, which enable LLMs to interact with external services through well-designed tools.

Its description says to use it when building MCP servers that integrate external APIs or services, whether in Python (FastMCP) or Node/TypeScript (MCP SDK). Both developers' languages are therefore covered by the same skill.